# Walkthrough: testing a tool that asks questions in the MCP Inspector TUI

Marco is testing an MCP server whose tool sends requests back to the client in the middle of a call. He uses the TUI, the MCP Inspector's terminal client, which advertises `sampling` along with the `form` and `url` modes of elicitation.

With the server connected, he presses `t` to reach the Tools tab. A tab's letter is one way to switch, and the `Left` and `Right` arrows are the other when the tab bar is focused. `Tab` carries focus along the sequence server list, tab bar, list, details, and `Shift+Tab` reverses it. In the list, `Down` moves to his tool, and `Enter` opens its form so that he can execute it.

While the call is in flight, the server sends a form elicitation, a request for user input described by a schema. A full-screen dialog appears, built like a tool form and containing a multi-select field. Halfway through typing, Marco hits `Esc` by accident. A one-line prompt offers `d` to decline or `c` to cancel. He presses a different key, returns to the form with his input intact, and submits it, which accepts the elicitation.

The server then issues `sampling/createMessage`. The TUI handles one request at a time, and this one gets its own dialog. At the top are the messages, the system prompt and the token budget. Beneath them is a response form asking for text, model and stop reason. Submitting would approve the request, but Marco wants to see how his server copes with refusal. He presses `Esc` and then `r`, which rejects the sampling request.